A platform engineer has inherited a monitoring setup and wants one place in her infrastructure code to see how tracing data from Anthropic is sent to her team's collector. The Anthropic Terraform provider, which is in public beta, has a data source named `anthropic_telemetry_destination`. It describes an OpenTelemetry destination, an OTLP/HTTP endpoint that belongs to an organization, and she looks one up by passing its `destination_id` (`tdst_...`).

What she needs is the read-only `traces` attribute, which holds the destination's settings for the traces it receives. It has four read-only fields: `content_mode` (String), `enabled` (Boolean), `endpoint_url` (String) and `max_content_bytes` (Number). Together they tell her what the exported spans contain, whether traces are received at all, the full URL that traces are posted to, and how many bytes of content one span can contain.